Keeping a Claude Managed Agents cloud environment on limited networking starts with an empty `limited` object. A configuration adds `allowed_hosts`, `allow_package_managers` or `allow_mcp_servers` only when the work calls for them. With the beta Anthropic Terraform provider, that minimal setup is expressed in HCL through the `config` argument of the `anthropic_beta_environment` resource type, as shown here:

```hcl
resource "anthropic_beta_environment" "dev" {
  name = "my-dev-env"
  config = {
    cloud = { networking = { limited = {} } }
  }
}
```